"If we never say how hard the model should work, what do we get?" The question comes up during review of a wedding-seating planner that routes requests to several Claude models and leaves that setting blank everywhere.

The setting is the effort parameter, which steers how much a model with adaptive thinking reasons, and its default depends on the model. On the Claude API the defaults are:

| Model | Default effort |
| :---- | :---- |
| Claude Fable 5.2 | `high` |
| Claude Opus 5.6 | `medium` |
| Claude Opus 5.5 | `medium` |
| Claude Sonnet 5.6 | `medium` |
| Claude Haiku 5.5 | `medium` |

A seating request moved from Claude Opus 5.5 to Claude Fable 5.2 therefore goes from `medium` to `high` without any other change. The router also needs one exception: a Claude model with no default effort value listed does not support the effort parameter.